**Why won't `client.Messages.Batches.Get(ctx, id)` work in Go? I have no options to pass.**

The call is missing its third argument. In the Anthropic Go SDK, the Message Batches service methods that act on a batch ID take a params struct right after that ID, even when the struct is empty:

```go
batch, err := client.Messages.Batches.Get(ctx, id, anthropic.MessageBatchGetParams{})
```

The same pattern applies elsewhere in the Claude Message Batches API service, and each method has its own type. `ResultsStreaming` takes `anthropic.MessageBatchResultsParams{}` after the batch ID, and `Cancel` takes `anthropic.MessageBatchCancelParams{}`. Having nothing to configure just means that you leave the braces empty.